**Q: I set `useAutoModeDuringPlan` to `false` in `~/.claude/settings.json`, so I assume the classifier is off in plan mode for every Claude Code session I run. Correct?**

Not in every case. That key, which controls whether the auto mode classifier reviews shell commands in plan mode, can be set in user, local or managed settings, and the location matters.

A `false` in managed settings or in `--settings` turns the classifier review off. A `false` in a user file like yours, or in a local file, can turn it off too, with two exceptions. First, it doesn't count if you exclude that file with an option such as `--setting-sources`; ignoring an excluded file requires Claude Code v2.1.314 or later. Second, cloud sessions can ignore a `false` that comes from a user or local file.